`POST /v1/oauth/token` is the endpoint where a workload using Workload Identity Federation (WIF) exchanges its identity token for a Claude API access token. On Google Cloud it is the middle of three steps: the workload fetches a Google-signed identity token from the metadata server, exchanges it at this endpoint, and then calls the Claude API with the token that comes back. A successful response contains an `access_token` starting with `sk-ant-oat01-` and an `expires_in` value measured in seconds.